**Onboarding memo: vault permissions for a new platform administrator**

You will be approving IAM policies for our Claude Platform on AWS account, and vault requests come up often. A vault holds credentials, and six actions in the `aws-external-anthropic` namespace govern it.

Two are reads. `ListVaults` allows `GET /v1/vaults`. `GetVault` allows fetching one vault, listing its credentials at `GET /v1/vaults/{id}/credentials` and reading one at `GET /v1/vaults/{id}/credentials/{id}`. When someone requests `GetVault` in order to recover a secret value, explain that it will not help: secret fields are write-only and never come back. Webhooks follow the same rule, as `GetWebhook` returns metadata and omits the signing secret.

Four are writes: `CreateVault` (`POST /v1/vaults`), `UpdateVault`, `ArchiveVault` (`POST /v1/vaults/{id}/archive`) and `DeleteVault` (`DELETE /v1/vaults/{id}`). A policy meant to block all write routes under `/v1/vaults` must deny each of the four.

Look hardest at `UpdateVault`, which authorizes these routes:

```text
POST   /v1/vaults/{id}
POST   /v1/vaults/{id}/credentials
POST   /v1/vaults/{id}/credentials/{id}
POST   /v1/vaults/{id}/credentials/{id}/archive
DELETE /v1/vaults/{id}/credentials/{id}
```

A teammate who asks for it to edit a vault also gains the power to add, change, archive and remove credentials. The same mapping matters for denies. A statement against `Create*`, `Delete*` or `Archive*` does not match `UpdateVault`, so a principal allowed that action keeps creating, deleting and archiving credentials.